**Questions and answers for teams evaluating Claude Security**

The answers below reflect Anthropic's description of Claude Security, its vulnerability-finding product, on October 21, 2026.

**Which models does it run on?**
Anthropic says that its full family of models powers Claude Security, and it names Claude Mythos as one of them.

**Must an organization have Cyber Verification Program access first?**
No. Claude Security does not require it.

**Does it work only with GitHub?**
No. GitHub repositories, including those on GitHub Enterprise Server, connect through the Claude GitHub app. Repositories on GitLab and other Git providers connect with an access token.

**What does a team configure to begin monitoring?**
It creates a project, connects its repositories to that project, and picks a branch and a scope for each repository.

**How does Claude Security judge what is worth flagging?**
It generates a threat model from the project's code, and subsequent scans use those threat models to decide which issues deserve a flag.

**Can the team change the threat model?**
Yes. The generated threat model is open to the team for review and editing.

**Does someone need to start each scan?**
No. After a deep baseline scan, Claude scans code changes regularly, based on their risk and complexity.